Ravi is writing an exclusion list for his dotfile sync tool and wants the MCP Inspector's stored credentials left out. He excludes `~/.mcp-inspector/storage` and is surprised that the credentials file still syncs. The default secrets file sits beside that storage directory, not inside it.

When the MCP Inspector uses its file secret store, it resolves the path in this order:

1. `MCP_INSPECTOR_SECRET_FILE`, if that variable is set.
2. `secrets.json` inside `MCP_STORAGE_DIR`, if that variable is set.
3. `~/.mcp-inspector/secrets.json` otherwise.

With neither variable set, Ravi needs to exclude `~/.mcp-inspector/secrets.json` by name. He can also give the store a path outside the synced folders:

```bash
export MCP_INSPECTOR_SECRET_FILE=/srv/private/inspector-secrets.json
```

Setting `MCP_STORAGE_DIR` alone changes the layout, because `secrets.json` then goes inside that directory.